Token Counting is an API operation on Claude Platform that counts tokens for an application. It is documented as its own topic, separate from creating a message and from batch processing. Instructions for using the token counting API, together with examples of it in use, are published at `https://platform.claude.com/docs/en/build-with-claude/token-counting.md`.